`npm install @anthropic-ai/sdk` is the command that adds the Claude API TypeScript SDK to a project. Once the package is present, a source file brings in the `Anthropic` class through the package's default import, and that class is what creates the client used to send requests to Claude.

```bash
npm install @anthropic-ai/sdk
```

```typescript
import Anthropic from "@anthropic-ai/sdk";

const client = new Anthropic();
```